Weeks ago, a hardware-store chain limited Claude access to its office addresses. Now a developer is about to connect Claude to paint-mixing and stock tools from a cloud Kubernetes cluster, plus a Linux host in a warehouse that sends traffic through a forward proxy.

The restriction is a Claude IP allowlist, and it affects an MCP tunnel in Claude Enterprise. The allowlist applies to both of the tunnel's token types, connect tokens and setup tokens, so the tunnel's traffic must leave from listed addresses.

The developer gathers the egress address, meaning the address that outbound traffic leaves from, of each cluster, host or forward proxy involved. An Owner or Primary Owner of the organization then adds them to the allowlist. Anthropic checks the address when setup runs and again when a tunnel client connects.